Two needs come up when caching the prompt prefix of a lengthening Claude conversation. The first is a cache breakpoint that keeps pace with new turns. Setting `cache_control` once, at the top level, puts it on the last cacheable block and advances it over time, which is automatic caching. The second is an explanation for a miss. A report of where the prefix changed relative to your previous request comes from cache diagnostics.